**Passive transcription and analytics for Zoom meetings**

Some Zoom projects need only to observe or transcribe a meeting. Others aim to keep resource usage minimal, to operate invisibly, or to process external meetings, provided permission has been given. For each of these cases, and for passive transcription and analytics generally, the Zoom plugin in Anthropic's knowledge-work-plugins repository points to the RTMS (Real-Time Media Streams) bot rather than a bot built on the Meeting SDK.